**Q: Claude for Legal CLA: threshold for "control"? I recall exactly 50% of shares being enough.**

You recall correctly. The Claude for Legal Individual Contributor License Agreement v2.2 sets the share test at ownership of "fifty percent (50%) or more of the outstanding shares", so exactly half qualifies. Share ownership is only one of three alternative tests, though. Control also exists where there is the power, direct or indirect, to cause the direction or management of the entity, whether by contract or otherwise. Beneficial ownership of the entity is the third route. Any one of the three is sufficient. The term is used to decide which related legal entities are treated as a single Contributor under the agreement with Anthropic, PBC.